A user who reaches the intervention details step a second time is offered three choices: skip it and go on to the fourth step, regenerate it, or exit. Regenerating replaces the existing text of protocol Sections 6-7, which cover the study intervention and discontinuation or withdrawal. Claude issues a warning along with these choices whenever the metadata already records `step_3_status` as "completed", following Step 3 of the clinical-trial-protocol skill in Anthropic's anthropics/healthcare repository.